**Questions and Answers Before Adding the LogMeIn Resolve Connector to Claude**

**What does the connector do?**
It brings a LogMeIn Resolve environment into Claude, so that a technician can put plain-language questions about the device fleet and act on the answers without going elsewhere. It is listed in the Claude marketplace on claude.com.

**Can someone use it without being a Resolve customer?**
A LogMeIn Resolve account is required.

**Does it help with inventory?**
The listing says it answers hardware and software inventory questions on the spot, covering what is deployed, where and on which version across all managed devices.

**Which tools relate to assets, software and devices?**
The listed asset tools include `create_asset`, `create_asset_common_model`, `create_asset_label`, `create_asset_location`, `create_asset_location_details`, `create_asset_manufacturer`, `get_asset` and `delete_asset`. The software tools include `create_software` and `delete_software`. For devices, the list includes `get_device`.

**Is it limited to Resolve data alone?**
No. The listing names connecting Resolve to a user's other tools as one of its uses and offers this request as an illustration: "Check this device's alert history in Resolve, then post a summary to our incident channel in Slack." That single request looks up information in Resolve and then sends a summary of it to a Slack channel.

**Who is it meant for?**
Resolve itself is a unified endpoint management (UEM) and remote monitoring and management (RMM) platform, and its users are internal IT teams and managed service providers.